Priya is planning her first Claude Code plugin and needs it to reach three things: a script on her laptop, a cloud service her team signs in to, and an internal API that accepts a token. She isn't sure whether one connection style suits all three.

The plugin-dev plugin in the anthropics/claude-plugins-official GitHub repository addresses this. Its mcp-integration skill includes `server-types.md`, a reference on the Model Context Protocol (MCP) server types that Claude Code plugins support. It recommends stdio for local tools, custom servers and NPM packages; SSE (Server-Sent Events) for cloud services and OAuth authentication; and HTTP for token-based auth and stateless interactions. Following those recommendations, Priya runs her script over stdio, connects the cloud service over SSE, and reaches the token-protected API over HTTP.